**Why Claude Code and Cowork need a second HIPAA step**

After a Claude Enterprise organization turns on HIPAA, its Business Associate Agreement (BAA) does not automatically extend to Claude Code or Cowork. Extending it takes another action by the Primary Owner, one that is currently open only to organizations that have an Anthropic account team. The action is applying the HIPAA configuration to Claude Code (local mode), meaning the terminal and the Claude Desktop Code tab, and to Cowork (local mode), meaning Cowork in Claude Desktop. Details appear in "Unified Claude Coverage for HIPAA customers."